**Q: I've read that Claude helps Amira decide which story suits which reading skill. Have I understood that properly?**

A: You have. Anthropic's case study on Amira Learning calls this use content analysis. Claude analyzes texts in order to match specific comprehension skills with appropriate passages for Amira, the company's AI reading tutor. The case study's example is that Claude might select a story with a vivid and rich setting to exercise the skill of explaining the influence of the setting on the plot.